# Decision guide: fix the attachment or fix the conversation?

When Claude Code rejects an image or PDF, the message tells you whether to convert the file, shrink it, re-export it or remove material from the conversation.

**Does an `Unable to resize image` message ask you to convert the image?** This happens when image processing is unavailable and the file header did not reveal the dimensions. Choose PNG, JPEG, GIF or WebP and reattach. For those formats Claude Code reads the dimensions straight from the header, without decoding.

**Does it report a dimension or size limit?** Examples are dimensions beyond the `2000x2000px` limit, or an image over the API limit where compression failed. Bring the image below the limit in your message by resizing or recompressing it before you attach it.

**Does it name an encoding?** A CMYK JPEG above the pixel limit cannot be sent, because Claude Code cannot decode it. Re-save it as an RGB PNG or JPEG. For an oversized animated WebP with an undecodable first frame, save that frame as a PNG or JPEG.

**Is it `PDF is password protected` or `The PDF file was not valid`?** Take off the password or re-export the document from its original application, then retry. Interactive sessions prompt you to double press Esc and try again, while the non-interactive messages suggest converting the file with a CLI tool such as `pdftotext`.

**Is it this message?**

```text
API Error: 400 Request rejected as unprocessable by the model (too many or oversized images, or unsupported parameters)
```

This text comes from the API, which has declined a request the model cannot process. If it keeps returning in a conversation with images or documents, change the conversation. Pressing Esc twice steps back past the turns that introduced them, and `/clear` starts over.